**`Shell cwd was reset to <dir>`**

`Shell cwd was reset to <dir>` is a notice that Claude Code appends to a Bash tool result. By default it appears when Claude runs `cd` in the main session and the command ends outside both the project directory and any additional working directories. In that case the new location (the shell's current working directory, or cwd) does not carry over to later Bash commands, and Claude Code resets to the project directory.